A freelance programmer added source references to a client's product-manual chatbot, and now the code that displayed Claude's replies no longer fits what comes back. It was written on the assumption that every answer is one plain string.

The change follows from how citations work in the Claude API. Citations let Claude point to the parts of a provided document behind its answer, and they are enabled with `"citations": {"enabled": True}` (Python) on the document block. Once enabled, Claude's response becomes more complex: rather than simple text, it is structured data that includes citation information for each claim. The programmer's display code should therefore handle both the answer and the citation data attached to its claims. For a PDF manual, that data includes the quoted supporting text, the document's index and title, and the start and end page numbers.